**Counting how often a reviewer overruled the fraud-review agent**

Both 0 and 1 are expected override counts in the Claude Cookbook's fraud-review example, which runs on Claude Managed Agents with MongoDB Atlas. Zero appears in an interactive run when the person concurs with every escalated recommendation. One appears when the `AUTO_APPROVE` flag's stand-in reviewer flips the seeded case `txn-review-struct`. The Python code gets the number by comparing `event_data["human_decision"]` with `event_data["recommended_decision"]` on `audit_events` documents whose `event_type` is `escalated_to_human`.

```python
def is_override(a):
    if a["event_type"] != "escalated_to_human":
        return False
    ed = a["event_data"]
    return ed.get("human_decision") != ed.get("recommended_decision")
```